**A large image alone versus with others**

A picture 5000px wide can go to Claude on its own, but it is too wide to be sent together with other images. A lone image is allowed up to 8000px in both height and width, whereas 2000px is the ceiling for both once multiple images are sent. These two values are the maximum image dimensions in the Claude API.